SEP-1034, a Model Context Protocol (MCP) proposal created on 2025-07-22, named user visibility as a security property of elicitation defaults. Elicitation lets a tool request information from a user on demand, and the optional `default` field gives a form field a starting value. According to the proposal, default values are visible to users, who can modify them before submission. Clients that support defaults SHOULD pre-populate the fields, while clients without that support MAY ignore them. The SEP is Final and historical, and the current specification with its changelog is authoritative.